**Why is there no timestamp on `event_delta`? Every other Claude Managed Agents event I store has one.**

The events you have been storing are persisted events. The two preview events, `event_start` and `event_delta`, differ from them: neither has its own `processed_at` or its own `id`. Their only identifier is the `id` of the event being previewed, found in `event.id` on `event_start` and in `event_id` on `event_delta`.

Their names differ as well. Persisted events in Claude Managed Agents (beta) follow a `{domain}.{action}` convention, and these two type strings are the exception to it, with no dot at all. Code that routes on the domain or requires those two fields needs a separate branch for them. For storage, use the buffered `agent.message`, which is the authoritative record.